An architect pays for Claude Pro through her iPhone and now wants to bring her three colleagues onto a shared plan. She expects to convert the existing subscription directly, but the way she bought it prevents that.

A Claude Pro, Max, or Ultra subscription purchased through the Apple App Store can't be upgraded to a Team plan in place. The order of steps is:

1. Cancel the iOS subscription through her Apple ID settings.
2. Start the Team upgrade.

Any refund for the App Store subscription has to be requested from Apple directly, at reportaproblem.apple.com, using the Apple Account that made the purchase. Apple grants such refunds at its discretion, and the Claude Support team can't access or refund App Store charges.